**Q: What does the JSON for a Claude Code hook look like? A working macOS example would help.**

The settings file, such as `~/.claude/settings.json`, has a `hooks` object whose keys are event names. Each event holds an array of entries. An entry has a `matcher` and its own `hooks` array, whose objects carry a `type` and a `command`. This example shows a macOS desktop notification on the `Notification` event, using `osascript`:

```json
{
  "hooks": {
    "Notification": [
      {
        "matcher": "",
        "hooks": [
          {
            "type": "command",
            "command": "osascript -e 'display notification \"Claude Code needs your attention\" with title \"Claude Code\"'"
          }
        ]
      }
    ]
  }
}
```

The name `hooks` appears twice: once at the top level for events, and once inside each entry for the commands to run.